Marisol drives a delivery van and already asks Claude for help with letters and meal plans. Her household money is spread across several places, and she wonders whether there is an add-on that would let her deal with it through the same assistant.

The Claude marketplace lists a plugin for this purpose called Era Context. Its tagline reads "Manage your personal finances using Claude," which matches what Marisol is after: her own money, handled with Claude. The listing is at claude.com/marketplace/plugins/era-context, and it carries an "Add to Claude" link that opens in a new tab. Below the description, the page names the tools that come with Era Context, among them `accounts__check_account_balance` and `insights__analyze_spending`, so she can read through them before she decides to add it.